`multiagent`, of either type, marks a Claude Managed Agents (beta) agent as one that other agents can't enlist. Two places are closed to it. One is another agent's roster, the set of agents that a coordinator can delegate to. The other is another agent's `workflows.predefined_agents`, the list of existing agents that dynamic workflow runs can use. Choosing `multiagent_20261001` or the other type makes no difference to this restriction.